**A subagent moves to another model while the session stays put**

In Claude Code, a subagent can end up working on a different model after one of its requests fails, while the session that launched it keeps its own model. Claude Code goes through the user's backup models one after another, and whichever takes the request is the model that the subagent carries on with. Those backups are the fallback model chain, for example:

```bash
claude --fallback-model sonnet,haiku
```

The `fallbackModel` setting defines the same kind of chain across sessions.